A sailing club's app narrates the morning forecast with Claude. Its developer created the object that gathers the streamed reply inside the `try` block, then reached for it below the closing brace and found the variable out of scope.

In the Anthropic Java SDK's streaming pattern, the `MessageAccumulator`, which builds the final message from stream events, is declared ahead of the try-with-resources block that holds the `StreamResponse`:

```java
MessageAccumulator accumulator = MessageAccumulator.create();
try (StreamResponse<RawMessageStreamEvent> streamResponse = client.messages().createStreaming(params)) {
    streamResponse.stream()
        .peek(accumulator::accumulate)
        .flatMap(event -> event.contentBlockDelta().stream())
        .flatMap(deltaEvent -> deltaEvent.delta().text().stream())
        .forEach(textDelta -> System.out.print(textDelta.text()));
}
Message message = accumulator.message();
```

With this order, the accumulator is still reachable after the block, which is where `accumulator.message()` is called. By then `forEach` has consumed all the events. That matters because the method throws unless the stream was read to its end.